**Help desk thread: "What model ID do I use on Google Cloud?"**

**Developer:** We call Claude Models on Google Cloud. How should I write the model ID?

**Support engineer:** That name covers two offerings, so I need one more detail. Anthropic operates Claude Models on Google Cloud (Anthropic managed). Google operates Claude Models on Google Cloud (Google managed), which is Claude on Vertex AI and part of Google Cloud's Agent Platform. Which host shows up in your request URLs?

**Developer:** The logs show `claude.googleapis.com`.

**Support engineer:** Then you are on the Anthropic managed offering. Vertex AI traffic goes to a host with `aiplatform` in it, such as `aiplatform.googleapis.com`. For a second check, look at the SDK client class and the IAM roles on the project.

**Developer:** The class is `AnthropicGoogleCloud`, and my account has `roles/claude.user`.

**Support engineer:** Both agree with the host. `GoogleCloud` in the client name, or `googlecloud` in Go, marks the Anthropic managed offering, and `roles/claude.user` is one of its roles along with `roles/claude.admin` and `roles/claude.viewer`. On Vertex AI you would see `Vertex` in the client name (`vertex` in Go) and Google's own roles for Vertex AI.

**Developer:** So the ID?

**Support engineer:** Write it the way the Claude API does: `claude-opus-5-6` or `claude-sonnet-5-6`. Put nothing in front of it, and don't use an `@` date separator. That answer is for the Anthropic managed offering; Vertex AI has its own request format.